**A cheaper helper with less room to read**

Ben analyzes server logs for an online shop. His main Claude Code conversation handles huge files comfortably, so he pointed a log-reading helper at a different model and expected the same capacity. The helper has far less room.

The context window, the space that holds what a model is working with, isn't passed down. For a subagent other than a fork, Claude Code sizes the context window by the subagent's own model, not the parent conversation's. Delegating to a model with a smaller window gives that subagent the smaller window, however large the parent's is. Ben should compare window sizes before choosing the subagent's model. He can set the `model` field in its definition to a model whose window fits the logs, or hand it smaller portions.